A developer at a staffing agency is writing the data class for a service that reviews employee requests to Claude, and has marked every field as a required string. The payload is the prompt frame of Inference hooks, a Claude Enterprise feature. Anthropic sends this JSON object to your AI security server before inference starts.

| Field | Type |
| --- | --- |
| `type` | string |
| `request_id` | string |
| `tenant_id` | string or null |
| `actor` | object |
| `source` | object |
| `messages` | array |
| `session_id` | string or null |
| `model` | string or null |
| `metadata` | object |

Three fields must accept null: `tenant_id`, the opaque organization identifier; `session_id`, the opaque conversation identifier; and `model`, the public model identifier. The text to review is in `messages`, which holds the conversation transcript up to the current model call. The class should also tolerate a missing `metadata`.